**No subject shown for our Slack Connect channel in Claude Tag. How do I allowlist it?**

The Claude Tag console doesn't display a subject (the identity token's `sub` claim, which names the agent) in cases such as a Slack Connect channel, a group DM, or a direct message from a member without a Claude account. An older thread can also use a subject that differs from the one its channel's page shows.

In these cases, read `sub` from the tokens you receive or from your cloud provider's logs. Before adding it to a rule, check that it starts with your organization's **Subject prefix**:

```text
wimse://identity.anthropic.com/org/<your organization ID>/agent/
```

Keep in mind that a subject found this way can belong to an agent shared by several channels, with no warning.